`[VERIFY: claim — check source]` is an inline confidence marker in the law-student plugin of Anthropic's claude-for-legal repository. It sits on a statement that the skill presents as likely correct but that the student should confirm before relying on it. The places to confirm it are the student's outline, casebook, prep course or the primary source. Five skills use the marker liberally: bar-prep-questions, case-brief, flashcards, legal-writing and irac-practice.